**An export script crashes on a long tool call**

Short tool calls decode cleanly, then a long one throws a JSON error. In Compliance API transcripts of local sessions (Claude Enterprise sessions on users' machines), tool arguments arrive as a JSON-encoded string, for example `"input": "{\"file_path\":\"tests/auth_test.py\"}"`. A string longer than the cap is cut and given a suffix, which breaks the JSON. The fix has two parts: decode only `tool_use` blocks whose `truncated` is `false`, and request the others again after raising the parameter that sets the cap, `tool_use_input_max_bytes`.